Claude Tag starts with no access of its own to an organization's external systems. Access is added after launch in two ways: the services Claude will work in, such as an issue tracker or a data warehouse, are connected, and repositories are granted to the Claude GitHub App. Members can additionally let Claude use their personal connectors, the ones on their own claude.ai accounts, for their requests. Claude Tag puts Claude in Slack for Team and Enterprise plans.